**An async call is already running, and a follow-up result with `tool_reference` blocks was rejected. How do I fix the request?**

The Claude Messages API returns ``a `tool_result` that holds a `tool_reference` block`` here, and the fix depends on the kind of follow-up.

For a progress update, strip the `tool_reference` blocks. If nothing else is in the result, delete the result too. Should the `user` message end up empty, skip the request and send the call's next result when it's ready.

For a late result that ends the call, strip the blocks as well, but keep the result. If it has no `content` left, add a short text saying how the call ended. In both cases, Claude doesn't receive the blocks you remove.